**Briefing: compaction, context management and effort in the beta Models API**

Three capability objects in the Claude platform's beta Models API follow one pattern. Each has an overall `supported` boolean and a set of named entries. The entries use `BetaCapabilitySupport`, an object whose single field, the boolean `supported`, indicates whether the model supports that capability. The object that holds a model's capability information as a whole is `BetaModelCapabilities`.

**Compaction.** `BetaCompactionCapability` reports whether the model accepts `compaction`, a top-level request parameter. It carries one entry per supported `compaction.type` value. The entry it defines is `summarize`, for the summarize compaction type.

**Context management.** `BetaContextManagementCapability` has entries for three strategies:

- `clear_thinking_20251015`
- `clear_tool_uses_20250919`
- `compact_20260112`

**Effort.** `BetaEffortCapability` gives details of effort (reasoning_effort) support, with entries for five levels: `low`, `medium`, `high`, `xhigh` and `max`.

**Where null can appear.** The three objects differ on this point, and code that reads them has to account for it. Every one of the three context management strategies is typed as `BetaCapabilitySupport` or null. In the effort object, `xhigh` alone can be null, and the other four levels are always `BetaCapabilitySupport` objects. The `summarize` entry of the compaction object is a plain `BetaCapabilitySupport` with no null option. A program therefore needs a null check before reading `supported` from `xhigh` or from any context management strategy.